**`default_config` vs `configs` in a Managed Agents toolset: what's the difference?**

They differ in scope. Both fields belong to the `agent_toolset_20260401` entry, the item in an agent's `tools` array that provides the built-in toolset in Claude Managed Agents (beta `managed-agents-2026-04-01`). `default_config` is a single object carrying the baseline settings for the toolset's tools. `configs` is an array, and each element picks out one tool by `name` and carries settings for it. In the JSON body of `POST /v1/agents`:

```json
{
  "type": "agent_toolset_20260401",
  "default_config": { "enabled": true, "permission_policy": { "type": "auto" } },
  "configs": [
    { "name": "bash", "enabled": false }
  ]
}
```

Here the default turns tools on with the `auto` permission policy, and the per-tool entry makes `bash` an exception by disabling it.